Reusing one parameter builder for both live Claude calls and batch jobs needs care, because some settings are not allowed in a batch. The batch version must leave out `stream`, `speed` and `fallbacks`, and must not set `max_tokens` to `0`. It must also avoid async tools: the wait tool and `status` on a `tool_result`. These restrictions apply to every request sent through the Message Batches API, Claude Platform's asynchronous processing for Messages API requests.